The Lightbringer plugin for Claude, a patent and invention management tool, gives users a way to search and read their intellectual property portfolio from the chat. Once the plugin is connected to the user's Lightbringer organisation, four kinds of portfolio content can be searched and read: inventions, patent applications, strategies, and reports.